**Keying plugin usage by RBAC group**

A group's display name is an unreliable key for plugin reports, because it turns null once the group is deleted or when the name can't be resolved. The tagged identifier, shaped like `rbac_group_...` and spelled as in the spend-limits API, stays stable. It shows up only after sending `group_by[]=rbac_group_id` to the Claude API's beta Get Plugin Usage endpoint, `GET /v1/organizations/analytics/plugins`. Users count toward every group they held during each covered UTC day, so grouped rows can sum above org-level totals. The name field is `rbac_group_name`; the key is `rbac_group_id`.